**Q: Managed Agents vaults, TypeScript SDK: full method list and return types?**

Vaults are the beta Managed Agents resource under which credentials are nested. The Anthropic TypeScript SDK manages them through `client.beta.vaults`, which has six methods:

```ts
client.beta.vaults.create({ ...params })            // POST /v1/vaults
client.beta.vaults.list({ ...params })              // GET /v1/vaults
client.beta.vaults.retrieve(vaultID, { ...params }) // GET /v1/vaults/{vault_id}
client.beta.vaults.update(vaultID, { ...params })   // POST /v1/vaults/{vault_id}
client.beta.vaults.delete(vaultID, { ...params })   // DELETE /v1/vaults/{vault_id}
client.beta.vaults.archive(vaultID, { ...params })  // POST /v1/vaults/{vault_id}/archive
```

Four of them, `create`, `retrieve`, `update` and `archive`, return `BetaManagedAgentsVault`. `list` returns `BetaManagedAgentsVaultsPageCursor`, and `delete` returns `BetaManagedAgentsDeletedVault`. Deleting and archiving a vault are separate methods with separate endpoints.